**Q: Everyone I follow talks about context engineering now. Doesn't that mean prompt engineering has been replaced?**

Anthropic's position is that it hasn't. The guide "Best practices for prompt engineering for 2026" says the shift toward context engineering doesn't diminish the importance of prompt engineering, the craft of structuring instructions to get better outputs from AI models. It describes prompt engineering as a fundamental building block within context engineering.

In the guide's account, every well-crafted prompt becomes part of the larger context that shapes AI behavior. The prompt works alongside conversation history, attached files and system instructions to create better outcomes.